Hannah reviews code on a MacBook and types the same sequence several times a day: new terminal window, change directory, start Claude Code, ask about open pull requests. She wants one short command for all of it.

On macOS, the built-in `open` command can launch a Claude Code deep link, a `claude-cli://` URL carrying a repository and a prompt. `open` passes the URL to the registered `claude-cli://` handler:

```bash
open "claude-cli://open?repo=acme/payments&q=review%20open%20PRs"
```

Hannah can put this line in a shell alias or script, swapping `acme/payments` for her repository's GitHub `owner/name` slug. The handler must already be registered on her Mac, which happens once she sends anything to an interactive `claude` session. When it works, a new terminal window opens with Claude Code running and "review open PRs" waiting in the prompt box.